**Q: When deciding what reaches a managed hook, how does Claude Code tell whether an environment write came from the organization or from a person?**

By the sec-default README's rule, a write is the organization's only when no person's plugin (one the user installed) stands behind it. A write made while serving a person's plugin belongs to the person, as does one made in a call that a person's plugin raised. Even an organization's own write becomes a person's if a hook changed its value before it was made. Plugins built into the CLI are counted as a person's for this purpose, with one exception: sec-default itself, in its seat.